**Three browser calls arrive together and only the first one actually runs. How many results go back: one or three?**

Three. Take a batched turn from the Claude API's browser use tool (`browser_toolset_20260801`), meaning several member calls in one turn: `left_click` on `ref_3`, then `type`, then `key`. If the click fails because the reference is stale, it gets the stale-reference error. The `type` and `key` calls each get a result like this, under their own `tool_use_id`:

```json
{
  "type": "tool_result",
  "tool_use_id": "toolu_01FkP8rTz6uYh2mNq4LsXw7v",
  "toolset_name": "browser",
  "is_error": true,
  "content": "Not executed: an earlier action in this turn failed."
}
```

Sending only the click's result breaks the conversation. A member `tool_use` from an earlier turn that has no matching `tool_result` triggers `invalid_request_error`, whether or not you ran the call.